`no matching key exchange method found` is a result of the SSH or SFTP check for the Claude Desktop older-servers change, whose steps apply to Claude for Government and Claude Desktop on third-party (3P):

```bash
ssh -o "KexAlgorithms=-diffie-hellman-*,mlkem*,sntrup*" -o "HostKeyAlgorithms=-ssh-dss*,ssh-rsa*" -p 22 git.example.com
```

When the command reports this message, add `ecdh-sha2-nistp521` alongside the server's current key exchange methods, so the existing methods stay in place. Then run the check again with the same server name and port.